# Questions about personal connectors in Claude Tag

Personal connectors are the ones on your own claude.ai account. They differ from Claude Tag connectors, which an admin applies in Slack and which hold service-account credentials.

**Does Claude Tag use my connectors automatically in a channel?**
No. The shared channel session runs only on admin-applied connectors. When a task you hand over needs something only your connectors can reach, Claude asks you before starting.

**Whose permissions apply after I allow it?**
Yours, for that part of the work, and the activity is recorded under your name.

**Can a coworker use my connector by replying in the thread?**
Their requests run with the channel's own access, not with your connectors. On your task, Claude Tag is designed to take direction from you and to read what others post as information rather than as instructions.

**How does a one-to-one direct message (DM) differ?**
Once you have connected a Claude account, the DM session runs with that claude.ai account, the way a Claude Code session on the web does. Your connectors are available, MCP servers you added included, and your credentials set the limit on what Claude can reach. Results are attributed to you, apart from pull requests, which the Claude GitHub App authors. An Owner can disable DMs for the organization.

**Which should I use?**
Put shared work in a channel. Use a DM for personal tasks, or when you would rather reach data under your own authenticated identity than through a shared channel credential.